**Directory provisioning and manual edits in Claude for Government**

Directory provisioning can overwrite what an owner sets by hand on the Claude for Government **Users** page. For any user whom the directory provisions, both the role (what the person can do in the admin portal) and the seat tier (which Claude models they can use and how much) can be replaced. **Unassigned**, the setting that leaves a user without a seat tier, is no exception and can be overwritten as well.